**Carta Investors**

Carta Investors is a plugin listed on the Claude marketplace. Its skills are write-capable, meaning they can update investor data as well as query it. Beyond investor data, the skills cover performance benchmarks, regulatory reporting, AGM (annual general meeting) deck generation, brand extraction and more. All of this works via the Carta MCP server.